**Q: What happens to GPL v3.0 licenses when a company is merged, split up or taken over?**

Section 10 of the GNU General Public License v3.0, reproduced for FFmpeg 7.0.2 in the THIRD_PARTY_NOTICES.md of anthropics/skills, calls this an "entity transaction": one that transfers control of an organization or substantially all its assets, subdivides an organization, or merges organizations. If propagation of a covered work results from such a transaction, each party that receives a copy also receives whatever licenses to the work its predecessor in interest had or could give under the automatic licensing rule. That party also gains a right to possession of the Corresponding Source (the License's term for the source offered with object code) from the predecessor, if the predecessor has it or can get it with reasonable efforts.